One item included with a Claude marketplace plugin for React Native apps runs after a tool call, and its name is `PostToolUse`. A second item, `UserPromptExpansion`, is listed right beside it. The plugin that includes both of them, alongside its skills for building, deploying, upgrading and debugging apps, is Expo.